A reseller supplies Claude API access to a travel agency whose itinerary chats run over many turns. After a deployment, attempts to continue existing chats come back as not found, and the developer suspects that stored conversation references were corrupted.

The deployment had changed which customer ID went out with each request. The agency has a `passthrough` user profile, the kind for a company that buys API access from a reseller, and its chats use message threads. If a conversation switches between a `passthrough` ID and another ID, or no ID, a request to continue its message thread returns a `404` error. The SDK thread helper responds by replaying the conversation in a new thread. To avoid the error, the developer sends the agency's same `uprof_` ID in the `anthropic-user-profile-id` header on every request in the conversation.